**A partner company has Claude in our shared Slack channel. When I tagged it, I got a private reply about "people in the host organization." Why does it turn me down?**

You're in a Slack Connect channel, one shared between companies, and the company that set up Claude Tag there has limited it to its own members. The sign is a reply only you can see that begins "This is a shared Slack Connect channel, and here I only act on requests from people in the host organization with a connected Claude account".

The way around it is to take your request to an internal channel belonging to a single workspace, or to a DM, and mention Claude there.